A program that manages members through the Admin API, or reads activity records through the Compliance API, needs a credential that matches its type of organization. For Claude Enterprise organizations, both of those APIs are served by one kind of credential, and the remaining APIs named on the Enterprise Admin API key scopes page use it too. That credential is the Enterprise Admin API key.